**Forced tool use: the list of Claude models that refuse it**

Forced tool use means setting the Messages API parameter `tool_choice` to type `any` (some provided tool must be called) or `tool` (a named tool must be called). Eight models reject both types with a 400 error:

| Family | Versions |
| --- | --- |
| Claude Opus | 5.6 and 5.5 |
| Claude Sonnet | 5.6 and 5.5 |
| Claude Fable | 5.2 and 5.1 |
| Claude Mythos | 5.2 and 5.1 |

With these, keep the default type `auto` and use the prompt to say when the tool applies.